**I'm reviewing a pull request where the second Claude API call carries one user message and a `previous_message_id`. Where did the rest of the conversation go?**

It is on Anthropic's side, held in a message thread. This beta feature of the Messages API (header `message-threads-2026-08-12`) keeps a conversation on the server for a short time. The first request uploaded the full conversation, the system prompt and the tools. From then on, each request needs only the new messages plus the `id` of the previous response. Before it calls the model, the API reassembles the complete conversation from what it kept. What comes back is the usual message, so the code that handles responses in that pull request can stay as it was.